**A ticketing agent that resumes its own paused job**

When a concert goes on sale, a ticketing company's agent runs a script that unpauses a deployment and posts a message to another session. The script executes in a `limited` cloud sandbox on Claude Managed Agents (beta, header `managed-agents-2026-04-01`), using the company's own key.

Owning the key gives no exemption. From a `limited` sandbox, these calls fail with a key from any organization:

- Redeeming a fallback credit (some Messages API requests).
- Creating or updating agents, sessions, environments or deployments.
- Sending session events.
- Running or unpausing a deployment.
- Adding a file to a session.
- Rotating a repository's token.

The error is 400 with a key from the session's organization, and 400 or 403 with another organization's key. The errors reach sandboxes in stages from December 14, 2026, so the company should move both calls out of the sandbox even while they succeed.